To slim down requests, the developer of a veterinary-clinic scheduler marks only the rarely used desktop actions for on-demand loading. The Claude API answers with an `invalid_request_error`. Moving the flag to the top level of the entry brings the same error.

The entry is `computer_toolset_20260801`, a client toolset: fixed member tools that the application runs. The flag is `defer_loading`, which keeps a definition out of the initial system prompt until tool search surfaces it. On a client toolset it is set per member inside `configs`, never on the entry, and every enabled member must have the same value. Under tool search the toolset loads and expands as one definition, so a mix isn't accepted.

Once every enabled member defers, the request must also declare a tool search tool, such as `tool_search_tool_bm25_20251119`, that isn't itself deferred. Only that can surface the toolset. `browser_toolset_20260801` follows the same rules.